Worried about half-written downloads, a hotel-operations developer fetches each housekeeping schedule twice and compares the copies. His real failures are different: occasionally the agent has finished and no schedule is listed at all.

In Claude Managed Agents (beta), output files reach the Files API list shortly after the agent finishes writing them, sometimes a few seconds after the session goes idle. A missing file calls for another list request after a short delay. The double download can go, because a file's upload is complete once it appears in the list. In the Python SDK, with an arbitrary retry count and pause:

```python
import time

for _ in range(5):
    files = client.beta.files.list(scope_id=session.id, betas=["managed-agents-2026-04-01"])
    if files.data:
        break
    time.sleep(2)
```

The `scope_id` filter needs that beta header. When several files are expected, check `filename` for the specific one before leaving the loop.